# fakechat: a test channel for Claude Code

Anthropic's GitHub repository anthropics/claude-plugins-official holds four plugins that its README calls Anthropic's channel plugins: Discord, fakechat, iMessage and Telegram. All four are kept in the `/external_plugins` folder. They share that folder with third-party plugins that were added before submissions moved to claude.ai/directory/manage, so the folder name alone does not show who made a plugin.

fakechat is the one built for testing. Distributed through the `claude-plugins-official` marketplace, it offers a simple browser UI for exercising the channel contract with no external service involved. A developer opens a browser and types, the messages travel to the Claude Code session, and replies return in-thread.

Two tools make up the plugin's tool set. The first, `reply`, sends a message to the browser UI. The second, `edit_message`, changes a message that was sent earlier, editing it in place. Between them, the assistant can post something new to the page or revise what it has already posted.

The fakechat README is direct about the plugin's limits, under the heading "Not a real channel". It says: "There's no history, no search, no access.json, no skill." The UI works in a single browser tab and starts fresh on every reload. The README sums up with the sentence "This is a dev tool, not a messaging bridge."